**Finding Microsoft 365 tool calls that users refused**

Searching an OTLP collector for `builtin_m365_call` records will not turn up calls that a user turned down, because Claude Desktop on 3P emits that event only for approved calls to the local Microsoft 365 connector. Refusals are tracked elsewhere. To find them, look in the session's telemetry for the `tool_decision` event and filter on a `decision` value of `reject`.